An online tea seller remembers a two-star review complaining that the tins arrived dented. The reviewer was a modest spender and hasn't ordered since. With bigger accounts also lapsed, the seller isn't sure this person deserves attention first.

According to the review-reputation skill in Anthropic's Small Business plugin, this person belongs at the top. The skill normally ranks quiet customers by past value, but it calls one pairing the strongest signal of all: a customer who left a negative review and then stopped ordering. Claude is told to flag those customers at the top of the list regardless of value.

The skill's reason is practical. These customers told the business exactly what was wrong and then left anyway, which makes them the most winnable because the fix is already known. The tea seller has no guessing to do about this customer, since the review names the dented tins.